To backfill two weeks of hourly token counts from late 2025, a developer on a chess-coaching app sets `limit=1000` on `GET /v1/organizations/usage_report/messages`, assuming it counts rows.

In Claude Platform's legacy Admin API usage and cost reports, `limit` counts time buckets, and its bounds depend on the bucket width:

| Width | Default | Maximum |
| --- | --- | --- |
| `1d` | 7 | 31 |
| `1h` | 24 | 168 |
| `1m` | 60 | 1,440 |

Two weeks is 336 hourly buckets, so the backfill takes at least two pages at `limit=168`. Follow `next_page` while `has_more` is true. The legacy `GET /v1/organizations/cost_report` pages the same way and is daily only.

Fetching consecutive pages can go faster than once a minute. Repeated polling, such as a monitor that rechecks recent usage, should stay at about once a minute.